An engineering manager restricts which models her team can use in Claude Code and asks a practical question: when Claude sends a helper off to read a web page, which model does the reading?

The helper is the built-in `web-fetch` subagent. By default it runs on whichever model the `haiku` model alias points to. A fallback applies when the subagent can't use that model, for example when the `availableModels` allowlist leaves it out. In that case `web-fetch` runs on the same model as the conversation that started it.

Her allowlist omits the model behind `haiku`, so each developer's page reads happen on the model of their own conversation. If she would rather pick the model herself, she configures Claude Code to run every subagent on one model. That choice covers all subagents, `web-fetch` among them.